**Claude Cowork availability by plan and platform**

Claude Cowork runs on desktop for every paid plan: Pro, Max, Ultra, Team, and Enterprise. Web and mobile access follows different rules. Pro, Max, Ultra, and Team plans have Cowork there, with the Team version in beta. Enterprise plans get Cowork on web and mobile only when an owner enables it.